**I searched the Claude Science orgs folder for my file's name and got nothing, and the files I do see have odd prefixes. Can I rename them to tidy up?**

Leave the originals alone. Copy what you need, and don't move, rename, or edit anything in the **orgs** folder, so you can still add that work from the standalone Claude Science app to Claude.

The prefixed names are normal. Each version is stored as a separate file, with a name like `v1a2b3c4d_Figure2.png`.

A name search can miss for two reasons: names in this folder leave out accented and non-English letters, and a file you renamed in the app may still carry its old name. Try searching by extension instead, such as `*.csv` in place of a word from the name.